A launch plan for a solar installer's quote-drafting backend includes a task titled "have a human approve Google's permission prompt for the server." The project manager added it after seeing such a prompt while opening the Claude Console.

That task can be deleted. With Claude Models on Google Cloud (Anthropic managed), Google's consent screen belongs to the Claude Console alone, the web interface opened from the Google Cloud console. API and SDK calls made from the team's own code aren't subject to it. What the backend needs to send messages is an IAM role on the project, `roles/claude.user`, along with Application Default Credentials for its identity.

Even among Claude Console users, the screen isn't universal. Google might show it on opening the Claude Console, but people who sign in with Workforce Identity Federation don't get it.